The range 3000-10000 is where Zoom Meeting SDK Web error codes fall, according to the troubleshooting index of the `zoom-meeting-sdk-web` skill in the partner-built Zoom plugin for Claude. A developer who meets one of these codes while embedding a Zoom meeting in a web app can look it up in the skill's list of all SDK error codes, kept in `troubleshooting/error-codes.md`.